What happens after a Legal Builder Hub setting changes is spelled out to the user in advance. Switch auto-update off, and "The hub will prompt you before applying updates instead of applying them automatically." Lower QA strictness from strict to middle, and `/skills-qa` "will report the same findings but not block install on the medium band unless you confirm." Add a watched registry, and `/registry-browser` includes it in searches while `/auto-updater` checks it on the next run. These are the sample explanations in the `customize` skill of Anthropic's claude-for-legal repository.